**We're building the permission set for Claude Desktop's in-app AWS sign-in. Which actions does it need to allow?**

That depends on the service your users reach Claude through. Claude Desktop on 3P signs users in with the IAM Identity Center permission set named in `inferenceBedrockSsoRoleName`.

For Amazon Bedrock, the permission set needs:

```
bedrock:InvokeModel*
```

For Claude Platform on AWS, it needs three actions:

```
aws-external-anthropic:CreateInference
sts:GetWebIdentityToken
sts:TagGetWebIdentityToken
```

The permission set is the one that lets users run Claude in the account given by `inferenceBedrockSsoAccountId`. For Claude Platform on AWS, include both `sts:` actions as well as the inference action. The role name key has been available since Claude Desktop version 1.6259.0.